A Claude Code CLI user who wants a screen that doesn't flicker, memory usage that stays level however long the conversation runs, and the ability to use a mouse is looking for fullscreen rendering. All three come from this one mode, which Claude Code offers as an alternative to its classic renderer. Expect possible changes in how it behaves, because fullscreen rendering is still at the research preview stage and feedback may reshape it.